A studio production manager watches new photos pile up faster than her team can describe them, so finished work waits in a queue before anyone can search for it. She wonders what monthly volume an automated approach has handled elsewhere.

Wedia Group, a provider of digital asset management (DAM) solutions, supplies a reference point. According to Anthropic's case study, with Claude integrated into its platform Wedia became able to process 20,000-30,000 new client images per month with automated metadata, meaning captions and other attributes generated without manual tagging. The case study says that this removed a major bottleneck in Wedia's workflow. The range matches what CTO Olivier Grenet said some Wedia clients produce each month.